**Elastic, Grafana Cloud, Honeycomb: are any of these OK as a destination for Claude traces?**

All three are. Anthropic counts Elastic, Grafana Cloud, and Honeycomb among its partner platforms for OpenTelemetry tracing, so each can receive traces from the Claude API and the Anthropic SDK. Elastic provides observability built on open source. Grafana Cloud is a fully managed open observability platform. Honeycomb is an observability platform as well.

OpenTelemetry is a vendor-neutral standard in which a trace records one request and a span records one step of it, such as a model request or a tool use. For SDK tracing, install the SDK and register a tracer provider. For API tracing, which requires the Admin permission, add a destination in the Claude Console or with the Admin API.